Why would a prompt that has not changed suddenly count as about 30% more tokens after leaving Claude Sonnet 4.6? A new tokenizer is the cause, and Claude Sonnet 5.5 shares it. The model that brought it to the Sonnet line also handles images at high resolution (2576px), offers five `effort` levels (`low`, `medium`, `high`, `xhigh`, `max`) and comes close to Opus quality on agentic and coding tasks. That model is Claude Sonnet 5, now an earlier Sonnet on the Claude API.